**Memo to an engineering manager: scheduling upgrades of the Anthropic Python SDK**

You asked why the team estimates some upgrades of the `anthropic` package differently from others. Our Python services reach the Claude API through this SDK, and the size of the version step tells us what the upgrade involves.

A *major* upgrade changes the first number of the version. It is the means by which we adopt a newer Claude API version, the version that each request is made under. Every major version of the SDK is tied to the API version that was current when it was released, so if the roadmap calls for a newer API version, the task to schedule is a major SDK upgrade. For `2026-10-21`, that means 2.0.0, the first release to use it.

A *minor* upgrade changes the second number and is not how we get a new API version. It still deserves a test run. The package follows SemVer (https://semver.org/spec/v2.0.0.html) only in general, and a minor version may contain backward-incompatible changes of three kinds:

- changes confined to static types that leave runtime behavior unbroken;
- changes to internals that are technically public but not intended or documented for external use;
- changes that the vast majority of users are not expected to feel in practice.

For each minor upgrade, I propose that we run the type checker and the tests, and look for any place where our code reaches into undocumented parts of the library. The SDK's repository, https://github.com/anthropics/anthropic-sdk-python on GitHub, is the project link to put on the ticket.